**Q: How does the tunnel stack prove its identity to Anthropic, and who ends up creating the CA certificate?**

That depends on how your MCP tunnel stack on Claude Platform (research preview) authenticates to the Tunnels API. There are two choices.

With programmatic access, the recommended one, you use Workload Identity Federation. The stack mints short-lived API tokens from your identity provider, fetches the tunnel token, and generates and registers a certificate authority (CA) certificate automatically.

With manual setup, the work is yours and the credentials are static. You take the tunnel token from the Claude Console, register a CA there, and supply a server certificate signed by that CA.